# Federation rules in the Claude API: identity, target and workspace

In the Claude API, a `FederationRule` is an authorization rule that binds an external OIDC identity to Anthropic. It does two jobs: it evaluates its match conditions, and it mints an OAuth access token for the target that it resolves. The step in which a caller obtains that token is called token exchange.

Two nested objects carry these ideas. In the example rule that the Archive Federation Rule endpoint returns, `match` contains `audience`, `claims`, `condition` and `subject_prefix`. The `target` object in that example is a service account: it has `"type": "service_account"`, a `service_account_id` such as `svac_01SDCCSbTxrXDpWc1phhtcfK`, and a `service_account_name`.

A minted token never spans several workspaces. Its scope is one workspace, and that workspace must be one in which the rule is enabled. If the rule is enabled for two or more, the caller picks among them at exchange time.

Whether the service account has to belong to that workspace depends on how the rule was enabled. When enablement comes from `workspace_ids` or `applies_to_all_workspaces`, membership is required, and the service account counts as an implicit member of the default workspace. A rule whose only binding is the legacy `workspace_id` field does not enforce membership.

Workspace targeting does not survive archiving. Once a rule is archived through `POST /v1/organizations/federation_rules/{federation_rule_id}/archive`, both `workspace_id` and `workspace_ids` are emptied.